Fetching a role through the Claude API's compliance endpoints requires two pieces of information: which organization is meant and which role within it. The organization's UUID is supplied as the string path parameter `org_uuid`. The role's ID is supplied as the string path parameter `role_id`. Together they complete the URL of the Get Compliance Role endpoint, `GET /v1/compliance/organizations/{org_uuid}/roles/{role_id}`, which returns that role as JSON.